Dariusz Aziz installs a plugin that ships large sample media files. When he opens the plugin's folder, the big files turn out to be tiny text stubs, and he wonders whether the install failed.

The install worked. Since Claude Code 2.1.274, plugin and marketplace clones leave Git LFS files as pointers and don't download them. Git LFS (Large File Storage) keeps big files outside the normal repository, and a pointer is the small placeholder left in their place.

To get the real files, Dariusz changes into the plugin's checkout and runs:

```bash
git lfs pull
```

That command fetches the files the pointers refer to. The same step applies to a marketplace clone that contains LFS files.